`bundle_on_call` answers a Claude Tag API request to change a Bundle that belongs to the organization's on-call setup. The status is `400`, and the message is:

```text
bundle_id: the on-call bundle is edited in claude.ai
```

As the message says, the change is made in claude.ai rather than through the API, which refuses even a request that would alter nothing. The Claude Tag API is in beta and available to Claude Enterprise organizations only.